**Q: What does the response look like when Claude decides to wait on an async tool? And does the API pause for me?**

On the Claude Messages API, a call to the wait tool (declared as type `wait_20261101`) looks like a call to any tool that your application runs. The response has a `stop_reason` of `tool_use` and contains a block such as:

```json
{ "type": "tool_use", "id": "toolu_02", "name": "wait", "input": { "timeout_seconds": 120 } }
```

The `timeout_seconds` input is optional. Claude sets it to cap this single wait, and the API does nothing with the value. No pause happens on the API side: your application does the waiting, applies any time limit, and then answers the call.